Three permissions guard a marina's berth-assignment tools: viewing slips, booking them, and billing. The developer wants proof that each one is enforced separately for agents in a self-hosted Claude Managed Agents deployment, whose signed grants a Keycloak realm accepts. In that realm, each scope of the MCP server has its own realm role.

The role removal test gives that proof, and it runs once per role, so three times here. Remove only that role from the test agent's user, and call a tool that needs it, in a new session with a vault credential that has every scope. The session's deployment log must have `did not accept`. Restore the role, and the same call must work.

Among the realm's test changes, this is the only one that can't stop any agent. The mapper URL, audience mapping, and claim name changes all can.